Anthropic's Claude for small business page makes three commitments about customer data. By default, Anthropic doesn't train on business data on Team and Enterprise plans. Customers own their inputs, outputs and data. Anthropic also says it doesn't sell customers' data or use what's in their tools to build products that compete with them.